To keep costs down, the author of a database migration helper built a timer. When Claude finishes a long SQL script, the tool waits a few minutes, then sends the next table with the same schema description in front. The expected discount on that repeated schema often fails to appear.

The timer starts at the wrong moment. With prompt caching on the Claude API, a default cache entry lives 5 minutes, measured from the start of the request that writes or reads it, not from the end of the response. Generation time uses up that lifetime. After a response that streams for 4 minutes, the follow-up request with the same prefix must start within about 1 minute of completion.

The fix is to count from when each request begins. Every use of the cached content refreshes the entry at no additional cost.